**Per-UTC-day sessions in the Claude Enterprise Analytics API**

The Claude Enterprise Analytics API tied sessions to the UTC calendar day in a rule announced on November 20, 2026, for chats in Chat and Cowork unified. Any one of three successful actions by Claude in the chat opened the session: running a Bash command, creating a file, or editing a file. Only the first such action that day marked the start. The session closed when the UTC day ended. The rule reached chats gradually.